An alert that fires whenever Claude's tool search comes back without tools will mix up two unrelated situations. In the Claude API, the tool search tool can finish normally and simply find nothing in the catalog. That case is a valid result: the content type is `tool_search_tool_search_result` and `tool_references`, the list of discovered tools, has no entries. A search can also break while it runs. Only this second case is a failure, and it is marked by a different content type, `tool_search_tool_result_error`.